Claude Desktop ignores an inference base URL from your bootstrap server (the endpoint that delivers per-user configuration) when that URL's origin doesn't match `bootstrapUrl` and the device has no `bootstrapOidc`, as in device-code and request-headers modes. Four keys are affected: `inferenceFoundryBaseUrl`, `inferenceBedrockBaseUrl`, `inferenceVertexBaseUrl`, and `inferenceGatewayBaseUrl`. The limit is narrow, since the server remains able to select MCP servers on other hosts, the provider, and the account that requests go to. Whichever authentication mode you use, the server therefore needs protection. This rule is called origin pinning.